**Q: I'm building a Zoom Video SDK bot on Linux and want it listening as soon as it's in the session. When do I start audio, and in what order do the calls go?**

The video-sdk/linux skill in the partner-built Zoom plugin (anthropics/knowledge-work-plugins) does this inside `onSessionJoin()`, a callback on your `IZoomVideoSDKDelegate` event-handling class. It fetches the audio helper, an `IZoomVideoSDKAudioHelper*`, from the SDK object with `getAudioHelper()` and checks that the pointer is non-null. It then calls `startAudio()` first and `subscribe()` second:

```cpp
virtual void onSessionJoin() override {
    printf("Joined session!\n");
    // Start audio subscription
    IZoomVideoSDKAudioHelper* audioHelper = video_sdk_obj->getAudioHelper();
    if (audioHelper) {
        audioHelper->startAudio();
        audioHelper->subscribe();
    }
}
```

Both calls sit inside the `if` block, so neither runs when the helper comes back null.